A backend engineer named Priya has been asked by her director, in a hallway conversation, what all her time with Claude Code is actually buying the team. She has a feeling about the answer but nothing written down. The Receipts plugin exists for that conversation. It is one of Anthropic's plugins in the `claude-plugins-official` marketplace, and it generates a personal Claude Code impact report, called "receipts", from her own session transcripts. Because the report is built from what her sessions recorded, she can show it instead of describing her impression from memory. She installs it with `/plugin install receipts@claude-plugins-official` and then runs `/receipts` to produce the report for the last 30 days.